**Matching an embedded Zoom webinar's controls to the user's role**

Attendees in a Zoom webinar cannot send video and stay unable to unmute until promoted, so their interface should differ from a presenter's. The recommended attendee layout hides video controls, disables the unmute button, and displays the Q&A panel and the raise-hand button, whereas hosts and panelists see every control. The Zoom plugin's Meeting SDK webinars reference in anthropics/knowledge-work-plugins expresses this recommendation as a function called `setupUI`.

```javascript
// Adjust UI based on role
function setupUI(role) {
  if (role === 'attendee') {
    // Hide video controls (can't send video)
    hideElement('#videoControls');
    // Show Q&A and raise hand
    showElement('#qaPanel');
    showElement('#raiseHandButton');
    // Disable unmute (until promoted)
    disableElement('#unmuteButton');
  } else if (role === 'panelist' || role === 'host') {
    // Full controls
    showAllControls();
  }
}
```